A misspelled word that stays unmarked in the Claude Code input box, even with the `spellcheck` setting enabled, can mean that the spell checker program isn't running. There may be no aspell, hunspell or ispell on the machine, or the `checker` field may name one that isn't there. The program may instead have failed two times in a row, or it may have needed over 15 seconds to respond three times. In each of these cases, the prompt spell checking feature of Claude Code draws no underlines.